**Q: New admin here. What changes for Claude Code users when I turn on `allowManagedModsOnly`?**

`allowManagedModsOnly` is an option on the built-in guard, a policy mod that Claude Code loads ahead of every mod a user installs. A mod is a plugin that runs code inside Claude Code. With the option unset, users' own mods run. With it set to `true`, only your organization's mods and the mods built into Claude Code run their hooks. Claude Code refuses every other mod, including one a user installed or named with `--plugin-dir`.

Set it in managed settings:

```json
{
  "pluginConfigs": {
    "cc-plugin-sec-default@builtin": {
      "options": {
        "allowManagedModsOnly": true
      }
    }
  }
}
```

Users' hooks in settings files, status lines and `/goal` aren't affected.